A film production company inherits a location-scouting agent from a contractor and needs a quick way to judge the code. It is a Python tool loop on the Claude API, running `claude-opus-5-6` with adaptive thinking and a permit-lookup tool.

Three questions cover the habits that every agent with thinking needs. Does the code read content blocks by `block.type` (`"thinking"`, `"tool_use"`, `"text"`)? It should, because a response may have no thinking block. Does it send each response back whole, with `messages.append({"role": "assistant", "content": response.content})`? Editing or rebuilding thinking blocks makes the API return a 400 error. Does it only add to the history? Preserved thinking ties each block to what came before it, so old messages stay as they are. Before production, the loop also needs handling for stop reasons such as `max_tokens` and a limit on requests per turn.